On busy afternoons, Lukas's cluster takes four or five minutes to find room for a new machine. By then the waiting Claude Code session has been offered again under a different order ID.

The Claude Code self-hosted orchestrator (public beta, Team and Enterprise plans) controls this with `--expected-spawn-seconds <sec>`. The value is the expected p99 time from the orchestrator receiving a spawn request to the runner registering, and it includes any wait for capacity on the platform. The orchestrator sends it on every poll as the server-side lease. If the lease elapses with no runner registered, the session is re-offered with a fresh order ID.

The default is 120 seconds, and the server enforces a range of 10 to 3600. Lukas raises it to match his slow cases:

```
claude self-hosted-runner orchestrator --hooks-dir /etc/claude/hooks --expected-spawn-seconds 360
```

All of his orchestrator replicas must share this value.